**Which Node version a v1 TypeScript MCP server template requires**

Node 18 or later is the requirement, written as `"node": ">=18"` under `engines`. In the same file, the entry point is `"main": "dist/index.js"`, the package declares `"type": "module"`, and the package name is `{service}-mcp-server` with the integrated service's name filled in. These values belong to the package.json template of the Node/TypeScript MCP Server Implementation Guide, found in the mcp-builder skill of anthropics/skills. Anthropic restricts that guide to projects already built on v1 of the MCP TypeScript SDK, `@modelcontextprotocol/sdk`.